Suppose a team builds a Claude plugin, a package of pieces such as skills or an MCP connector, and hands it out directly or rolls it out within its own organization. How the plugin was distributed decides where its usage numbers live. Directory listings report through the developer portal, but for self-distributed or organization-internal plugins like this one, the team looks in Claude Code, Anthropic's command-line coding tool, or opens the plugin's page in claude.ai.